**Showing partial output, then keeping the whole reply, on a message thread**

A chat interface built on Claude API message threads (beta header `message-threads-2026-08-12`) may display text while it arrives and save the complete message afterward. The SDK thread helper covers both steps. In Python they look like this:

```python
with thread.stream(...) as stream:
    message = stream.get_final_message()
```

TypeScript pairs `thread.stream(...)` with `stream.finalMessage()`, and Ruby pairs it with `stream.accumulated_message`. Elsewhere the complete message comes from the thread: `thread.SendStreaming(...)` then `thread.LastMessage` in C#, `thread.SendStreaming(ctx, params)` then `thread.LastMessage()` in Go, `thread.sendStreaming(...)` then `thread.lastMessage()` in Java, and `$thread->sendStream(...)` then `$thread->lastMessage()` in PHP. Those four languages never surface a refusal there.